Rafael builds logistics software on Google Cloud and wants to relabel a secret that his agent uses. He knows the short path that ends in the vault and credential IDs, but he cannot tell where his project belongs in the address.

For Google Cloud (Anthropic managed), Update a Credential is a POST to this URL:

```
https://claude.googleapis.com/v1/projects/$ANTHROPIC_GOOGLE_CLOUD_PROJECT/locations/global/workspaces/$ANTHROPIC_GOOGLE_CLOUD_WORKSPACE_ID/invoke/v1/vaults/$VAULT_ID/credentials/$CREDENTIAL_ID
```

The address has two halves. Before `/invoke` come the project, the `global` location and the workspace ID. After it comes the same `/v1/vaults/{vault_id}/credentials/{credential_id}` path that the Claude API uses, where `vault_id` identifies the vault containing the credential and `credential_id` identifies the credential to change. Rafael fills in the four variables and sends the request with `anthropic-beta: managed-agents-2026-04-01`, since the endpoint is in beta. A Google access token authenticates the call.